**Cleanup finished, agent still working**

You archived the agent, archived its deployment, and deleted the vault that held its credentials, yet a Claude Managed Agents (beta) session is still active. That is expected. None of those steps halts a session already under way, and neither does pausing the deployment, archiving the vault, or archiving or deleting a single credential. What stops the model response in a running session is a separate event, `user.interrupt`.